After Claude Desktop crashes in the middle of a long draft, a copywriter named Beatriz asks her administrator whether a report went to Anthropic and whether her text was in it.

In an Enterprise Admin Console deployment, Claude Desktop has two kinds of telemetry. Essential telemetry consists of crash and error reports, and non-essential telemetry consists of product analytics. Neither contains prompt or response content, so a report doesn't carry what she asked Claude or what Claude answered.

Anthropic stores both kinds unless an administrator turns them off on the **Telemetry & updates** page, and both are on until then. One more condition applies in Claude Desktop 20.3155.0 or later: the app also sends no crash or error reports if the organization has certain data terms, such as zero data retention. The administrator's answer depends on those switches, the app version, and the terms.